`tunnel-connect-` followed by a timestamp is the name given to a replacement connect token Secret on a Helm install of a Claude Enterprise MCP tunnel where you store the token yourself. Inside the Secret, the token sits under the key `connect-token`.

```bash
(
  printf 'Connect token: '; read -rs TOKEN; echo
  [ -n "$TOKEN" ] && printf %s "$TOKEN" |
    kubectl -n mcp-tunnel create secret generic "tunnel-connect-$(date +%Y%m%d%H%M)" \
      --from-file=connect-token=/dev/stdin
)
```

`kubectl` prints the name, which you then set as `tunnel.connectTokenSecret`. An install with another name uses that name instead of `mcp-tunnel`.